A radio station's upload wrapper obeys one rule: never resend when the header says `x-should-retry: false`. It therefore stopped after the playlist-notes plugin got a `503` with `registration_pending`, which means that the files were stored but the skills were not fully registered with claude.ai.

Here the Claude Platform Plugins API calls for one more upload of the same files, despite that header and even while the first version's scan is `processing`.

- **After Create a plugin:** The plugin exists, and a second create returns `409 plugin_name_taken`. Upload the files as a version of `details.plugin_id`.
- **After Create a version:** The version was stored as `details.plugin_version_id`. Wait out any `retry-after` time, then send the same request again.

The extra upload stores an identical version, which is normally served at once. Members can then lose the plugin through content scanning.